# Audit checklist: does this Claude spend report cover everything?

A successful response from the beta Usage and Cost Analytics API (`/v1/organizations/analytics/usage` and `/v1/organizations/analytics/cost`) can still describe less than the whole company. Check these points before labelling a figure "total".

**Regions, on Claude Platform on AWS.** Each call includes only workspaces in the AWS region of the endpoint that received it. Confirm that the job calls every region's endpoint, using the Claude Platform on AWS base URL and authentication in place of an Admin API key, with AWS IAM allowing `ListAccountUsage` and `ListAccountCost`.

**Key level, for parent organizations.** Reporting across child organizations (those linked under a parent) needs a `read:analytics` key created at the parent level. Rows are summed over the children by default. To see which children contributed, rerun with `group_by[]=organization_id`, a parameter reserved for parent keys.

**Organization filter.** `organization_ids[]`, also parent-only, narrows the report to the listed children. An ID outside the parent's children contributes nothing.

**Membership changes.** The set of children is taken at request time. Former children are excluded completely, while current ones bring usage that predates their joining, so rerunning an old range can give a different sum.

**HIPAA readiness.** Children with it enabled are left out, and no field in the response flags the omission.

**Filter spelling.** An unrecognized API key ID, workspace ID or `models[]` name matches nothing and raises no error, unlike the legacy Usage and Cost API, which rejected unknown key and workspace IDs. Verify IDs against the List API Keys and List Workspaces endpoints or the Claude Console, and keep each list to 100 values or fewer.